**Briefing: how focus areas line up with review points in review-contract**

Before it begins a review, the review-contract skill in the Legal Productivity Plugin (anthropics/knowledge-work-plugins) tells Claude to ask about focus areas, meaning any specific concerns the user has. This is one of four context questions, alongside the user's side, the deadline and the deal context. The skill offers three sample answers, and each names a topic that is also one of its clause categories.

**"data protection is critical."** The data protection category has five key review points: the DPA (data processing agreement) requirement, processing terms, sub-processors, breach notification and cross-border transfers. Confidentiality is a separate category, reviewed for scope, term, carveouts and return/destruction obligations.

**"we need flexibility on term."** Under term and termination, the skill lists duration, renewal, termination for convenience, termination for cause and wind-down.

**"IP ownership is the key issue."** For ownership of intellectual property, the points are pre-existing IP, developed IP, work-for-hire, license grants and assignment.

The remaining categories belong to the skill's minimum coverage as well. Representations and warranties are checked for scope, disclaimers and survival period. Governing law and dispute resolution covers jurisdiction, venue and arbitration vs. litigation. The assignment clause is examined for consent requirements, change of control and exceptions.

A user who names no focus area still gets a review, because the skill has Claude proceed on partial context and note its assumptions.